The Zoom Apps SDK is loaded in the Zoom plugin's Hello World Zoom App with a script tag pointing to `https://appssdk.zoom.us/sdk.js`. The quick start attaches a warning, marked critical, that declaring `let zoomSdk` causes a SyntaxError. Its frontend therefore assigns `window.zoomSdk` to a variable with a different name, `sdk`.

```html
<script src="https://appssdk.zoom.us/sdk.js"></script>
<script>
  // CRITICAL: Do NOT use "let zoomSdk" - causes SyntaxError
  let sdk = window.zoomSdk;
</script>
```